**`BetaDreamUsage`**

`BetaDreamUsage` reports the tokens that a dream has used so far in the Claude API's beta Dreams feature. A dream is an asynchronous job that produces a reorganized memory store from past sessions. The counts are zero while the dream is `pending` and update while it is `running`. They can keep changing after a cancel.